**Q: Zoom plugin Mute Bot listener: which callbacks, which includes, and where does the auto-accept happen?**

In the Mute Bot example from the Zoom plugin's Windows Meeting SDK guide (anthropics/knowledge-work-plugins), `MuteBotAudioListener` inherits the audio event interface `IMeetingAudioCtrlEvent` and overrides four callbacks: `onUserAudioStatusChange`, `onUserActiveAudioChange`, `onHostRequestStartAudio` and `onMuteOnEntryStatusChange`. The file begins with four includes and the SDK namespace:

```cpp
#include <windows.h>
#include <cstdint>
#include <meeting_service_components/meeting_audio_interface.h>
#include <iostream>

using namespace ZOOM_SDK_NAMESPACE;
```

The host's unmute request is accepted in `onHostRequestStartAudio`, and only when the handler is non-null:

```cpp
void onHostRequestStartAudio(IRequestStartAudioHandler* handler) override {
    std::cout << "[AUDIO] Host requested unmute - auto accepting" << std::endl;
    if (handler) {
        handler->Accept();  // Automatically accept host request
    }
}
```

Of the other three, `onUserAudioStatusChange` and `onMuteOnEntryStatusChange` only log, and `onUserActiveAudioChange` is left empty because this bot does not need it.